Enrolled, in progress, completed and withdrawn are the four statuses that the Claude API's beta organization endpoints define for an Academy Enrollment, which is one member's record in one Claude Academy course. Their types are, in the same order, `BetaAcademyEnrollmentEnrolledStatus`, `BetaAcademyEnrollmentInProgressStatus`, `BetaAcademyEnrollmentCompletedStatus` and `BetaAcademyEnrollmentWithdrawnStatus`. The type that covers all four alternatives is named `BetaAcademyEnrollmentStatus`.